# Briefing: deploying the Chat SDK × Managed Agents quickstart off the Node server

**What can move.** The research-analyst quickstart at `managed-agents/chat-sdk` in `anthropics/claude-quickstarts` pairs Vercel's Chat SDK with Claude Managed Agents. Its four `/api` routes are one platform-neutral Hono app in `src/app.ts`, and every import there is Web-standard. The shipped host is `src/main.ts`, a local Node server that also builds the page on request. Any host able to run a fetch handler can mount the same app by using `deployedApi()` instead of `api`. The page is then served statically, built with the esbuild recipe lifted from `bundleApp` in `src/main.ts`; keep its `process.env.NODE_ENV` define, which React needs.

**Before the URL exists.** `getUser` is the function that resolves a caller's identity, and the demo version trusts everyone. An unprotected URL lets anyone research on your bill and read every transcript. Turn on the platform's access protection first, and regard it as a stopgap until `getUser` performs real authentication.

**Configuration.** Set three values as env vars or secrets on the platform:

```
ANTHROPIC_API_KEY
CLAUDE_AGENT_ID
CLAUDE_ENVIRONMENT_ID
```

CLI credentials from `ant auth login` exist only on the developer's machine. When a value is missing, `deployedApi()` answers with a 500 that names the variable, rather than failing deep inside the SDK on the first call. Timing matters as well: `src/managed-agents.ts` has the Anthropic client read `process.env` at module scope, so secrets must be present before imports run. Non-Node runtimes need the platform's Node-compat env shim enabled.

**Duration.** The `/api/chat` route holds its response open for the entire research turn, which lasts minutes, whereas serverless synchronous function limits are often seconds. Confirm that long streaming responses are allowed before relying on the platform, or move the turn into a queue.